Giving the sign-in, sign-up and password-reset screens of the Xsolla Login widget a custom theme, brand or visual style is a task with its own skill in the Xsolla AI Toolkit plugin for Claude. The widget in question is Login Widget 2.0, `@xsolla/login-sdk`, and the main route for restyling it is API-based. The skill responsible is login-styling.